A JSON body whose `type` is `claude_chat_deleted` signals that a Claude chat has been permanently deleted. For a chat with the ID `claude_chat_abc123`, the body reads:

```json
{
  "claude_chat_id": "claude_chat_abc123",
  "id": "claude_chat_abc123",
  "type": "claude_chat_deleted"
}
```

The ID appears under `claude_chat_id` and again under the deprecated `id`. This is the 200 response of the Claude API's Delete chat compliance endpoint, `DELETE /v1/compliance/apps/chats/{claude_chat_id}`.